**Where a machine-wide skill goes for Claude Desktop's Code tab**

To make a skill available to all users of a Windows machine, place it at `C:\Program Files\ClaudeCode\.claude\skills\<skill-name>\SKILL.md`. A Linux machine uses `/etc/claude-code/.claude/skills/<skill-name>/SKILL.md`, and a Mac uses `/Library/Application Support/ClaudeCode/.claude/skills/<skill-name>/SKILL.md`. Pick the path by the machine that runs the session: for an SSH session to a Linux host, the Linux path on that host applies. These are the install locations for enterprise skills in Claude Desktop's local and SSH Code sessions.